Kofi manages identity for a company that has both a Claude Enterprise plan for staff and a separate Console organization for its engineers. He is ready to link Claude to Ping Identity but cannot remember which settings page to open for each.

The WorkOS setup flow, which supplies the values needed for Ping Identity single sign-on, starts in a different place depending on the account type. For Claude Team and Enterprise plans, it is at claude.ai/admin-settings/identity. For Console organizations, it is at platform.claude.com/settings/identity. Kofi starts the SSO setup flow on the matching page and leaves it open next to his Ping admin console, since the steps move between the two: values such as the ACS URL and Entity ID are copied out of the flow, and PingOne's IdP metadata is uploaded into it.